`cache_read_input_tokens` stuck at zero across repeated Claude API requests with supposedly identical prefixes indicates a silent invalidator, a change in the prompt's bytes that breaks prompt caching without an error. Finding it means diffing the rendered prompt bytes of two requests, or using cache diagnostics, which can also localize the point. The `usage` fields cannot do the locating. Reads land only on positions where a previous request wrote a breakpoint, so `usage` reveals that the prefix broke, with reads collapsing and often reaching zero, but not where.